A small team wants a bot that triages bug reports in their GitHub repositories. They have an agent that points at GitHub's tool server, an environment, and stored credentials. What remains is starting a run that actually logs in.

With Claude Managed Agents (beta), that happens at session creation. The agent names its Model Context Protocol (MCP) servers, and the session supplies authentication by listing vaults, which are collections of credentials registered once and referenced by ID. In the Python SDK the call looks like this:

```python
session = client.beta.sessions.create(
    agent=agent.id,
    environment_id=environment.id,
    vault_ids=[vault.id],
)
```

Here `agent`, `environment` and `vault` are the objects the team created earlier. `vault_ids` takes a list. For the credential to be used, the vault needs one whose `mcp_server_url` points at the same server as the `url` the agent declared in `mcp_servers`.